An audit may turn up several service credentials that Claude should no longer use from Slack, and they can't always be removed the same way. For most, code can send the credential's ID in a delete request to the Claude Tag API, a beta limited to Claude Enterprise organizations. The exception has to be deleted in claude.ai, because the API can neither update nor delete it. That exception is the read-only Bundle credential, the kind whose `read_only` value is `true` when you list the Claude Tag Bundle's credentials.